`scope` and `token_lifetime_seconds` are the two authorization settings on a federation rule in Workload Identity Federation for the Claude API. They apply to the access token that Anthropic mints when a JWT matches the rule. The OAuth `scope` defaults to `workspace:developer`, which gives the same access as a workspace API key, though some products lock the scope for rules created from their flow. `token_lifetime_seconds` defaults to 3,600 and can be set anywhere from 60 to 86,400.